**Q: I assumed synthetic policy documents should be clean and simple, with every test question fully answerable from them. Is that the right way to test a support bot?**

Not according to the planning text in the Claude Cookbook recipe "Generate synthetic test data for your prompt template," a notebook that uses `claude-sonnet-5-5`. That plan, which guides how test values get generated, says a few edge-case details such as exceptions and conditions make a test case more useful. One generated policy set, for example, makes clearance items final sale and charges a $9.95 restocking fee on items over 40 lbs returned for reasons other than a defect.

The plan also says a policy-grounded bot should handle three kinds of questions: those the policies cover, those they only partly cover, and those they don't cover. Answers should stay accurate and not invent information.